**`environment_token_revoked` (Claude Compliance API)**

The `environment_token_revoked` activity, listed by `GET /v1/compliance/activities` in the Claude Compliance API, records that an environment access token was revoked. In the Claude Console this token is called an environment key. Two string fields identify what was affected: `environment_id`, the tagged ID of the environment the token granted access to, and `token_id`, the tagged ID of the revoked token.